Airtree's Data Lead built a one-hour course to onboard the venture firm's staff to Claude Cowork, tailoring it to the different functions in the firm. The course started with the basics, moved on to connecting tools the team already used, and built up to creating Skills, which automate routine tasks. Partner Jackie Vullinghs said the team's reaction at the end was not "this seems useful" but "this is going to change how I work."